The credential that the Claude for M365 add-in keeps on a device depends on how the user signed in. An access token paired with a refresh token, which the add-in uses to obtain fresh access tokens, comes from signing in with a Claude account. A Google refresh token scoped to `cloud-platform`, stored alongside the administrator-configured OAuth client ID and client secret, comes from a Vertex AI sign-in.